Two days before a launch deck is due, a product marketer still has an empty slide where real customer quotes and examples should go. She knows that customers have praised the feature, but she has nothing that she can trace to where it came from.

The `customer-evidence` skill in the Endgame plugin for Claude addresses this gap. As described in the Claude marketplace listing, it finds, evaluates and packages source-backed customer evidence for GTM (go-to-market) work. Those three steps match her needs: locating material, judging it and putting it together.

The skill is meant for requests for customer proof, examples, quotes, references, case-study material, win evidence or product feedback. Once the Endgame plugin is added to Claude, she can ask for customer quotes and examples about the feature, or for case-study material if the deck needs a longer story.